**Everything from the server except one tool**

Picture an agent in Claude Managed Agents (beta) that should keep the tools of its GitHub Model Context Protocol (MCP) server but lose `delete_repository`. There is no need to enumerate the tools that remain, since they are enabled by default. Name the unwanted tool, mark it disabled, and leave `default_config` out of the server's `mcp_toolset` entry. The line that does the work is the toolset's `configs` array:

```json
"configs": [{ "name": "delete_repository", "enabled": false }]
```